**No tag in the request, yet tag access is required**

Grouping by `claude_project_id` or filtering by `claude_project_ids` names no tag, but with a parent organization's key the request still depends on project tag access. Should any child organization that it reads lack that access, Claude Platform's beta Usage and Cost Analytics API (header `analytics-usage-cost-2026-08-24`) returns a `400` error. The way around it is to name only the organizations that have access, using `organization_ids[]` in curl, `organizationIds` in Java, `organizationIDs` in PHP, `OrganizationIds` in C#, `OrganizationIDs` in Go, or `organization_ids` elsewhere.